**Q: One client, four targets: Claude Platform on AWS, both Google Cloud variants, and Foundry. What's the safe way to send several betas to all of them?**

Join the names with commas in one `anthropic-beta` header:

```http
anthropic-beta: feature1,feature2,feature3
```

That is how to send multiple beta (experimental) features on Claude Platform on AWS, Claude Models on Google Cloud (Anthropic managed), Claude Models on Google Cloud (Google managed) and Claude in Microsoft Foundry. Avoid splitting the names over repeated headers. The Google managed variant reads a single `anthropic-beta` header and ignores the rest, so any beta placed in an additional header doesn't take effect. Separately, remember that not every platform accepts every beta, although the names are identical wherever they are accepted.